**New to Amazon Bedrock. Will on-demand compaction keep Claude Mythos 5.1's thinking valid there?**

Treat it as unavailable for that pairing. On-demand compaction (beta `compact-2026-09-04`) has an append-only form in which `thinking` blocks in the turns you keep stay valid. That form exists on five platforms: the Claude API, Claude Platform on AWS, Google Cloud Vertex AI, Microsoft Foundry and Claude in Amazon Bedrock (`bedrock-mantle`).

Platform support does not mean that every model is covered, because the supported models differ by platform. If Anthropic's documentation does not list a model on your platform, assume that the form is not available for it. On Amazon Bedrock, Claude Mythos 5.1, Claude Mythos 5.2 and Claude Fable 5.2 are examples of such unlisted models.